# Briefing: limits to know before planning a Zoom meeting with breakout rooms

**Scope.** These points are as stated in the breakout rooms reference that ships in the Zoom plugin's meeting-sdk skill (partner-built, in the anthropics/knowledge-work-plugins repository). Breakout rooms are the smaller groups into which a host divides a meeting, and the main session is the meeting they split from.

**Size.** Capacity depends on the account type.

| Account type | Maximum rooms | Maximum participants |
|---|---|---|
| Standard | 50 | 500 total |
| Large Meeting Add-on | 100 | 1,000 total |

An event that needs 60 rooms is over the Standard limit and within the add-on's limit.

**Staffing.** Co-hosts share most of the host's powers: either role can create rooms, open them, close them, assign participants and broadcast messages. The exception among these actions is moving a participant between rooms, which only the host can do. Regular participants have none of these permissions.

**Recording.** A cloud recording covers the main session and nothing else. A local recording covers only the room in which the recorder is present. The host cannot record a breakout room without being in it.

**Start of the meeting.** Rooms can be pre-assigned, meaning that names and participants are set when the meeting is created. They do not open by themselves. The reference labels this point critical: there is no API to auto-open pre-assigned rooms, and the host must open them manually when the meeting starts.